**Your `messages` array during a downgrade from Claude Fable 5.1**

The `messages` array is never edited by the Claude API when a conversation is downgraded from Claude Fable 5.1 to Claude Opus 5 or Claude Fable 5. Those older models cannot read Claude Fable 5.1's `thinking` blocks, so the API leaves the blocks out of that one call and does not bill their tokens, while the client's history still holds them. The reasoning is missing for that request only. As of 2026-09-03, the request was not a 400 with `prefix_mismatch_behavior` (the setting for edited history) at either `"error"` or `"drop_block"`.